**Seeing Claude Code's first-run setup again during a clean test**

If the first-run setup screens reappear while you test Claude Code against a clean configuration, the test is working as intended. Going through setup once more on the first launch signals that Claude Code is using the fresh directory rather than `~/.claude`. Managed settings still apply at that point, and connectors still load with a claude.ai account login. The setting behind the repeated setup is the `CLAUDE_CONFIG_DIR` variable, pointed at a fresh directory such as `~/claude-clean/config`.